**Q: I started using mcpdo from the MCP Inspector and it seems to run something in the background. What files does that leave on my disk?**

The background process is `mcpdod`, the daemon that keeps mcpdo's connections open between commands. It writes four files of its own, all inside the daemon directory: `mcpdod.sock` (the IPC socket), `mcpdod.lock` (the single-instance lock), `mcpdod.token` (the IPC bearer token) and `mcpdod.log` (its stderr). The socket file exists only on Unix, meaning macOS and Linux. On Windows the daemon listens on a named pipe instead.

The daemon directory comes from `MCP_INSPECTOR_DAEMON_DIR` if that is set, then `MCP_STORAGE_DIR`, and otherwise `~/.mcp-inspector`. OAuth state and secrets are not among these four files, because the daemon saves them through the Inspector's shared `oauth.json` and secret store. This describes Inspector v2.